**Avoiding a silent connection to the wrong machine in Claude Desktop**

A provisioning tool that recycles host names creates a risk: a Claude Desktop user can land on a machine other than the one they expect and see no warning. This happens when no record of the host's key exists and the SSH option `StrictHostKeyChecking` has the value `no` or `accept-new`. For every host produced by the command in an `sshHostCommands` entry, the safeguard is to leave host key checking enabled and maintain a `known_hosts` file.